**Q: Respiro's agent setup: which roles?**

Kostiantyn Vlasenko's multi-agent architecture for Respiro, his iOS stress management app, included a TCA architect agent, a Swift developer agent, a Metal specialist, a code reviewer, and more. These agents all ran in parallel across different modules. According to Anthropic's May 1, 2026 profile, the design came after a research step. Vlasenko first used Claude to study how agent systems work and to find out which Apple APIs could feed his stress-detection logic, and then he had Claude help build out the architecture itself.